The Jasper plugin, according to its Claude Marketplace listing, brings several kinds of a user's Jasper material into Claude: brand voices, audiences, style guides, knowledge as context and product details. The listing also says the plugin includes agents for two purposes, GEO and multi-language translation. It introduces all of this with the phrase "Bring the power of Jasper into Claude."